**I figured `agent.thread_message_received` always means the main agent got something back. Then it appeared on a child thread's stream. How come?**

The direction is relative to the thread whose stream carries the event, and it isn't tied to the main agent. In a multiagent session of Claude Managed Agents (beta), `agent.thread_message_received` means that a message from another thread arrived on this stream's thread, and `agent.thread_message_sent` means that this stream's thread sent one to another thread. On a child's stream, "received" therefore describes the child's incoming message.

Your reading holds on the primary thread. There, received messages are reports or questions from another agent, and sent messages are tasks or follow-ups from the agent that the session runs.